"My drone's controller won't join the home Wi-Fi," says one ticket at a hobby drone store. The next asks where a parcel is. The store's developer wants the Claude API to sort coarsely first and finely afterward, and needs a starting layout.

A two-level classifier hierarchy provides one. The top-level classifier assigns each ticket to "Technical Issues," "Billing Questions" or "General Inquiries." Each category can then have its own sub-classifier:

- Technical Issues: Software Installation, Hardware Troubleshooting, Network Connectivity and others
- Billing Questions: Invoice Clarification, Payment Processing, Refund Requests
- General Inquiries: Product Information, Order Status, Partnership Opportunities and others

The Wi-Fi ticket belongs under Technical Issues and then Network Connectivity. The parcel ticket belongs under General Inquiries and then Order Status. Because multiple classifiers can add latency, Anthropic recommends Haiku, its fastest model, for this approach.